An engineering manager is cataloging the skills in the partner-built Zoom plugin from Anthropic's knowledge-work-plugins repository. For the one about putting Zoom's support bot in iPhone apps, he needs to record whether teammates can call it themselves and which wording is tied to it.

Both answers sit in the frontmatter, the metadata block at the top of the `virtual-agent/ios` skill file. The skill is marked as not user-invocable, and it lists five trigger phrases:

```yaml
user-invocable: false
triggers:
  - "virtual agent ios"
  - "wkwebview zva"
  - "support_handoff ios"
  - "zoomCampaignSdk:ready ios"
  - "wkusercontentcontroller"
```

His catalog entry can therefore show `user-invocable: false` alongside those exact strings. The triggers reflect the skill's subject, which is Zoom Virtual Agent iOS integration through `WKWebView`.